**`expected` by grader type**

`expected` changes meaning with the grader in a Claude app eval. Under a programmatic check, such as exact match or a label from a fixed set, it is the literal target. Under pairwise comparison, where a judge picks the better of two outputs, it is the baseline response to compare against. Under a model-graded pointwise rubric, where a second Claude call scores one output, it might be rubric text written for that case, which the judge reads.